A school vice principal missed the staff meeting because she was covering a class. The meeting was recorded on Zoom, but she has fifteen minutes before pickup and wants to know what was decided and what comes next.

She can turn to the Zoom for Claude connector, which is listed in the Claude marketplace. Its listing says it gives access to recording-specific resources, meaning materials tied to a meeting's recording. These include transcripts, summaries, next steps, and playback links. With little time, she can ask in Claude for the summary and the next steps first. The transcript gives her the wording of a discussion when the summary is too brief, and the playback link is there for when she wants to watch the recording itself that evening.